Preserving `/workspace` between a session's messages is the reason the claude-quickstarts `openshell/` demo stops each sandbox instead of removing it, and no automatic cleanup follows. Clearing the leftovers takes one command:

```
openshell sandbox delete $(openshell sandbox list --selector app=shs-openshell --names)
```

Wait until no session is live before running it, because it also removes running sandboxes and discards the decision logs. The entries it clears are the OpenShell sandboxes named `shs-*`.